**The regular-file test for paths from eval data**

The regular-file test decides whether a hand-written eval or hillclimb page in the `claude-api` skill's tooling may read, inline or link a path found in data, such as an id or a `ref`. The path passes only when it is a regular file resolving inside the flow directory, laid out as `.claude/hillclimb/<flow>/`. For the inputs review page, the boundary is the directory the inputs came from. Four kinds of value always fail: a symlink, a path with `..`, an absolute path and a URL.